**A 429 or 5xx while resuming on a thread**

Rate or server trouble on a resuming thread request, meaning a 429 or a 5xx error, is not a matter for the thread error table. Those errors go to Resumable Messages troubleshooting, along with codes prefixed `resumption_`. The table covers only an `error_code` prefixed `thread_`. While working through one of those, you might get a newer response; treat it as the turn's next response, and swap in its token if it paused. These rules cover message threads on the Claude API combined with the Resumable Messages beta.